# Design note: an `org:admin` credential for organization resources in Terraform

**Decision.** The provider block that manages our organization resources through the Anthropic Terraform provider on the Claude API uses a federation profile whose rule has the `org:admin` OAuth scope. Its service account holds the admin organization role.

**Rejected: a personal or service account key scoped to the organization.** Such a key cannot manage service accounts, workspace service accounts or federation resources. It handles workspaces only when its owner is an organization admin, and it reaches Claude Managed Agents resources only when the block sets `workspace_id`. For changes to workspace members, external keys or OpenTelemetry destinations, an `org:admin` credential is the one to use. One failure weighed heavily: when an apply replaces a destination's credentials and the API refuses the key, the old credentials stay in place, and exports end as soon as the observability platform revokes them.

**Rejected: an individual's `--scope org:admin` login.** It works while that person remains an organization admin. After they lose the role, the API reports service accounts, workspace service accounts and federation resources as "not found", even though the login still holds the scope.

**Known failure mode.** A federation profile that lacks `org:admin` gets the same "not found" answer, whereas an API key would be plainly refused. For resources already under management, `terraform plan`, `terraform apply` and `terraform destroy` then halt with an error such as "Cannot tell whether the resource exists". Nothing is dropped from state. Recovery means giving the managing block an `org:admin` credential whose user or service account has the admin organization role, then repeating the command.

**Left outside Terraform.** Some changes require the Claude Console whatever scope the provider holds. Managing a federation rule that grants `org:admin` is an example, so the rule behind this profile is maintained in the Console.